"The enterprise AI transformation guide for retail" is an Anthropic guide whose first stated learning goal concerns use cases. Readers are meant to learn how to identify high-impact use cases that are specific to retail. The foreword describes the range as running "from customer service automation and content generation to demand forecasting and inventory optimization."